**Q: I just connected our GitHub repo as a plugin marketplace for our Claude Team org. Do I have to kick off the first import myself?**

No. On Claude Team and Enterprise plans, connecting a GitHub repository to an organization plugin marketplace (a collection of plugins that owners distribute to members) starts an initial sync automatically. Later updates depend on the "Sync automatically" option in the GitHub creation flow. It is on by default, and you can switch it off there if you'd rather control updates yourself. Turning it on or off requires admin-level access to the repository on GitHub. Whichever you choose, clicking "Re-sync" on the marketplace starts a sync by hand at any time. Marketplaces are managed in Organization settings > Plugins & skills, on the "Marketplaces" tab.